The `/pre-meeting` skill in Anthropic's Claude for Financial Advisors plugin gives two reasons for reading each data source through a `source-extract` subagent instead of a direct tool call. First, raw payloads such as email threads, full holdings tables and an estate look-back stay out of the main context, so the prep document is assembled from one compact block per data source rather than one raw dump. Second, extraction for every data source happens at once rather than sequentially in Claude's own reasoning.